Zoom's classic OAuth scope `phone:master` includes APIs for outbound calling exception rules at four levels: account, site, user and common area. Examples are Add account level outbound calling exception rule and List site level outbound calling exception rules. The scope, which applies to sub accounts' Zoom Phone information, also includes APIs for outbound calling countries and regions and for customized outbound caller ID phone numbers. The Zoom plugin in Anthropic's knowledge-work-plugins repository records this in `classic-scopes.md`.